**Agent Skills integration across agent architectures**

The core Agent Skills integration does not change with an agent's architecture. Only the implementation details differ, and they depend on two questions. The first is where skills live, which differs between an agent that runs locally and one that is cloud-hosted or sandboxed. The second is how the model accesses skill content, either by reading `SKILL.md` files itself or through something the developer provides. An implementer follows the path that fits their agent and need not support every scenario.